An in-house developer is building a question box over her company's contract archive. The agreements are long, and colleagues need the exact contract that answers their question. Summary Indexed Documents, described with Python code in the Claude Cookbook guide "Summarization with Claude" (August 7, 2024), fits this need. It is an advanced approach to Retrieval-Augmented Generation (RAG), in which relevant material is retrieved and given to a model to answer a query. Its distinguishing trait is that it operates at the document level: every document gets a concise summary, and a model ranks those summaries by relevance to the query. The guide says the method offers advantages over traditional RAG techniques particularly with large documents or when precise information retrieval is crucial. The guide's implementation writes the summaries with `claude-sonnet-5-5`, has Haiku rank them, and then answers the query.